**Why do people add `--no-browser` when they run `claude mcp login`? Isn't a browser needed to authorize?**

You do finish in a browser, but the question is which device's browser. With Remote Control, the Claude Code session runs on one machine while you may be on a phone or another computer. `claude mcp login` must run in a terminal on the session's machine, and `--no-browser` stops it from launching a browser there, where you might not be sitting:

```bash
claude mcp login "claude.ai Slack" --no-browser
```

Here the command prints a claude.ai link for the Slack connector and exits. You open the link on the device in front of you and authorize on claude.ai.